**One setting, two names**

Priya manages Claude Desktop for a company where the Macs and Windows laptops get settings through device management, while a few contractors use a local file. She wants to paste the same key names into both places.

The Claude Desktop configuration changelog is the place to check first. It lists managed configuration keys by the release in which they first shipped. Each key has an MDM (mobile device management) key name for plist or registry deployment, and an equivalent JSON shape for local-file or bootstrap remote configuration. The two names can differ.

For example, v20.24353.0 (2027-01-05) added the MDM key `inferenceTokenWindowPeriod`. In JSON, the same setting is `windowPeriod` under `tokenLimits`:

```json
{
  "tokenLimits": {
    "windowPeriod": "monthly"
  }
}
```

Priya uses the MDM name in her plist and registry payloads and the JSON shape in the contractors' file.